The `block_binding` object, part of `thinking` in a Claude Messages API request, configures preserved-thinking enforcement. With the `thinking-binding-controls-2026-08-01` beta header present, the API accepts it wherever the request's `thinking` type allows it. A conversation that moves between models can therefore keep `block_binding` in its requests, on the condition that every model in the route accepts the object with the thinking type being sent.